**Does the location need configuring on Anthropic-managed Google Cloud?**

It doesn't need any change. A developer writing an environment file for Claude Models on Google Cloud (Anthropic managed) fills in the project ID and the workspace ID and can skip the location, which already defaults to `global` and should remain so. This applies to the platform's beta SDK clients in any language. If a different value turns up in an existing configuration, set it back to `global`; the variable that holds it is `ANTHROPIC_GOOGLE_CLOUD_LOCATION`.